Say Claude has just added a missing colon to a `for` loop in `primes.py`, and your application has saved the file. Running tests, or otherwise checking that the code behaves as expected, shows whether the edit did its job. Doing so after Claude modifies a file is recommended for applications that use the Claude API's text editor tool (`str_replace_based_edit_tool`), where the practice is called verifying changes.